User profiles block message reads in the Safety Cases API (beta) on two platforms: Claude Platform on AWS and Claude Models on Google Cloud (Anthropic managed). A flagged message that was sent with a user profile can't be read there. Adding the `anthropic-user-profile-id` header doesn't unlock it, since every message read that includes the header fails. The alternative is the message's Transcript file in the workspace's Case bucket, which is available only if the workspace has a Case bucket.